**Resolving a pinned certificate mismatch after gateway sign-in**

*I operate our Claude apps gateway with several replicas. Developers finish the browser step of Claude Code's `/login`, then hit `Cloud gateway sign-in was not completed` plus a TLS mismatch. What should I change, and what will they see afterward?*

Serve a single certificate for the gateway's hostname. Terminating TLS once at the ingress is one way to do it. Then have each affected developer run `/login` again, because the failed attempt left Claude Code with no gateway credential. Tell them what to expect: if the certificate you now serve differs from the one whose fingerprint Claude Code pinned, the trust prompt appears again and carries a warning that the certificate changed.